**Comparison: two kinds of table in an S&P Global tear sheet**

Company tear sheets built by the S&P Global tear-sheet skill (in Anthropic's anthropics/financial-services repository) use tables in two distinct ways. The governing rule is that bordered tables are reserved for financial data only. For that reason market cap, EV (enterprise value) and stock price in the header appear as inline key-value pairs instead of in a bordered grid.

| | Header key-value block | Financial data table |
|---|---|---|
| Borders | None | Thin, #CCCCCC |
| Shading | None | #D6E4F0 header row with bold dark text; body rows alternate white and #F2F2F2 |
| Layout | Two columns at 50% each, full page width | Numeric columns right-aligned |
| Content | Bold label plus regular value on one line | Financial figures |

The header block sits under a full-width #1F3864 navy banner showing the company name in #FFFFFF white. Ticker, HQ, founded, employees and sector fill the left column, while market cap, EV, stock price and shares outstanding fill the right, with exact fields depending on the audience. A typical entry reads "**Market Cap** $124.7B". The skill calls this two-column spread "the single most important visual signal that distinguishes a professional tear sheet from a default document."

Financial tables add cell padding of 40 DXA at top and bottom and 80 DXA at left and right, DXA being a length unit in which 360 equals 0.25 inch. Their fills must use `ShadingType.CLEAR`, never `SOLID`, which causes black backgrounds.

All of these colors, along with the #2E75B6 accent, are defaults that a firm may swap for its brand, just as it may change the font or the disclaimer text.